An engineer at a hotel chain wants to close the direct path out of the cluster that hosts its reservation lookup tools. The Claude Enterprise MCP tunnel already shows as connected, so he assumes the new company proxy is carrying the traffic.

Being connected proves too little. A tunnel client without the forward proxy's address connects directly to Anthropic, passes the connection checks, and then loses its connection once the egress policy closes that route. On a running Helm stack, he should remove the direct route only after `doctor` passes on every gateway pod:

```bash
kubectl -n mcp-tunnel exec <pod> -c tunnel-client -- \
  /tunnel-client doctor --config /etc/tunnel-client/config/tunnel-client-config.yaml
```

Here `<pod>` is the pod's name. The check passes when each of the two `relay.anthropic.com` hostnames has a `path` line naming the forward proxy and an `auth` line starting with `OK`.